**The `agent` parameter of Create Session on Amazon Bedrock**

`agent` identifies which Claude Managed Agents agent a new session runs when you call the beta `POST /anthropic/v1/sessions` endpoint on Amazon Bedrock. It takes three forms. A plain ID string pins the agent's latest version for the session. An object with both `id` and `version` selects that specific version. An object whose `type` is `"agent_with_overrides"` references the agent and adds configuration overrides. The string form looks like this:

```json
{
  "agent": "<agent ID>",
  "environment_id": "<sandbox ARN>"
}
```